Versioning, soft delete, retention policies, object retention, default holds and Requester Pays are bucket settings to leave alone on a Google Cloud bucket that `customer-bucket-setup-gcs.tf` created for Enterprise Frontier Safeguards (beta) customer-owned storage. Don't turn versioning off, and don't turn any of the others on. Likewise, add no lifecycle rule that deletes objects, and neither change nor remove the Terraform file's rules, roles, grants or labels. Altering what the file created can lose data or end Anthropic's access to the bucket.